**An allowlist test for attestations in effect**

Only two values mark an attestation as in effect in Security posture results from the Claude Compliance API, so code should accept those two and reject everything else, including values it has never seen. In Python, for a parsed control whose `attestation` is not `null`:

```python
in_effect = control["attestation"]["state"] in ("in_force", None)
```

The `None` case is JSON `null`, which occurs only on a manual control and is equivalent to `in_force`. The test is false for `review_due`, `setting_changed` and `check_passing`, the known values of `state` for an attestation that is not in effect.